**Q: A colleague told me the MuleSoft plugin in the Claude marketplace has a tool for cost optimization recommendations. True? And what else is there for cost?**

Your colleague is right. The tool is named `fetch_cost_optimization_recommendations`, and it is one of four cost tools that the Claude marketplace lists for the MuleSoft MCP (Model Context Protocol) server. The remaining three are `fetch_cost_overview`, `fetch_cost_instances` and `fetch_cost_instance_timeseries`. All four names share the prefix `fetch_cost_`. Cost also appears in the listing's feature descriptions, where the Monitor feature is said to track traffic, cost and performance across every service.